**Does retrying a refusal carry a surcharge?**

A finance reviewer asks whether letting the Claude API pass refused requests to a second model adds a service fee. It does not. The only charges are for model attempts that count as billable, and the rate for each one comes from the model that did that work. If the first model's attempt is billable and another model answers, both appear in the cost, each at its own prices. This is how server-side fallback, a beta feature on the Claude API and Claude Models on Google Cloud (Anthropic managed), is priced.